**`webhook-id` and `webhook-timestamp` in Inference hooks**

`webhook-id` and `webhook-timestamp` are headers on the signed requests that Anthropic sends to an AI security server, the verdict service used by Inference hooks (Claude Enterprise organizations only). The first uniquely identifies the delivery, equals the body's `request_id`, and works as an idempotency key. The second gives the Unix time of signing in seconds, as a decimal string. Reject a timestamp more than 5 minutes from your server's clock in either direction, as this fragment of a Python verification function does:

```python
TOLERANCE_SECONDS = 300

signed_at = int(timestamp)
if abs(time.time() - signed_at) > TOLERANCE_SECONDS:
    return False
```